**Which groups a bulk rename has to skip**

A university IT administrator, Mei, plans to add a department prefix to every permission group in her Claude Enterprise organization. Some of those groups arrived automatically from the university's identity provider, and she assumed that one loop would relabel them all.

The Claude API's beta Update RBAC Group endpoint, `POST /v1/organizations/rbac_groups/{rbac_group_id}`, renames an RBAC (role-based access control) Group, but not every one. Groups provisioned by an identity provider have the source type `"scim"`, and they cannot be modified via the API. This endpoint cannot rename them.

Mei splits her list before running anything. A group object carries a `source_type` field, which reads `"direct"` in the endpoint's example response. She leaves every `"scim"` group out of the loop and sends rename requests only for the others. The RBAC Groups API as a whole is limited to Claude Enterprise organizations.